**Should I just start pasting my research into Claude and learn as I go?**

*I'm keen to get going. My plan is to drop in whatever I'm working on and sort out my approach later. Is that reasonable?*

Claude Academy's AI Fluency for Scientists (beta) course recommends the opposite order. Before an AI sees your work, make a plan that settles two things: how you will collaborate with it, and which data you feel comfortable sharing. The part of the course called "Lay the groundwork" covers this, and it leaves you with an understanding of different approaches to collaborating with AI plus your own rules for what to share. Those rules are used later, as in lesson 19, which asks you to pick a decision that your sharing rules let you discuss.